Anthropic's Applied AI team works directly with engineering teams to translate Claude Code deployment patterns into an organization's specific requirements. Those patterns appear in the May 14, 2026 article "How Claude Code works in large codebases," where Anthropic says they have worked across many of its customers. Anthropic adds that any remaining complexity requires judgment specific to the organization's codebase, tooling and organization.